An integration engineer copies field names from a stored TRES Finance rollup rule into a query and wonders whether `min_amount` can be sent just as it appears.

It cannot, under the conventions of the tres-rollup-review skill in the TRES Finance plugin for Claude Code. The rule JSON, as stored or returned, uses snake_case. The skill, however, requires that all GraphQL variable keys and nested input fields use camelCase, never snake_case. A stored `min_amount` therefore goes in as `minAmount`, `internal_account_id` as `internalAccountId`, and `subtx_type` as `subtxType`.

The engineer also needs the right connection in place. The skill lists its compatibility as "Requires TRES Finance MCP connector", and all of its GraphQL runs through that connector's `execute` tool. The casing difference matters whenever a rule is read from TRES and then used as input to a query.